**Q: Isn't a non-goals section just padding? I figured I'd have Claude Cowork list what we're building and leave it there.**

Non-goals are worth asking for. When Claude Cowork calls out both goals and non-goals in a PRD (product requirements document), scope stays honest, because the things your team decided not to do matter as much in review as the things it decided to do. A short instruction in the prompt is enough: "call out the goals and non-goals." Once the draft comes back, read both lists against what you told Cowork during its interview with you. Cowork fills gaps with reasonable guesses, so fix anything you didn't decide before the PRD goes to review.